**Reactions, read state and threads for a Zoom Team Chat message**

Marking a Zoom Team Chat message read or unread is done with PATCH `/chat/users/{userId}/messages/{messageId}/status`, the operation called `markMessage`. Reacting to a message is also a PATCH, sent to `/chat/users/{userId}/messages/{messageId}/emoji_reactions` and called `reactMessage`. Retrieving a thread is a GET on `/chat/users/{userId}/messages/{messageId}/thread`, called `retrieveThread`. Each extends the single-message path of the Zoom Team Chat API, and each is listed in the `team-chat.md` reference of the Zoom plugin in anthropics/knowledge-work-plugins.